At a logistics company, Priya's platform team and the developer-tools team both need to set organization-wide rules for Claude Code, Anthropic's agentic coding tool for the terminal. Each edit to the one shared policy file means waiting on the other team.

Claude Code 2.1.83 added a drop-in directory, `managed-settings.d/`, that sits alongside `managed-settings.json`. Separate teams can deploy their own independent policy fragments into it, and Claude Code merges those fragments in alphabetical order. Priya's team can ship its file and the other team can ship theirs, with file names deciding the merge order.

The same release added the `disableDeepLinkRegistration` setting. It prevents Claude Code from registering the `claude-cli://` protocol handler, the handler behind deep links. A team that does not want that handler registered can use this setting to stop it.